**I'm new to the Claude Compliance API. What does one message in a remote session transcript look like, and what happens if a message is huge?**

Every item in the `data` array of the remote session messages response (Claude Enterprise only) has an `id`, a `role` of `user` or `assistant`, a `created_at`, and a `content` array whose blocks are `text`, `tool_use`, or `tool_result`:

```json
{
  "id": "csev_01BcDeFgHjKmNpQrStUvWxY4",
  "role": "assistant",
  "created_at": "2026-07-01T17:04:06Z",
  "content": [
    {
      "type": "text",
      "text": "I'll start by reading the spreadsheet...",
      "truncated": false
    }
  ],
  "sent_by_user_id": null,
  "content_unavailable": false
}
```

If the API can't return a message's content at all, for instance because it exceeds size bounds, that message has `content_unavailable` set to `true`. Check the flag so your parser can record the gap.